**I was told system messages inside `messages` can never be cached, so they get reprocessed every turn. True?**

No. An ordinary mid-conversation system message, a `role: "system"` entry added partway through a Claude Messages API conversation, is cacheable. After you send it, it is part of the stable history. On the following turn, either move your `cache_control` breakpoint to a block past it or let the top-level automatic caching field do that, and the message is read from the prompt cache just as other turns are.

The exception is the turn-scoped kind, a beta feature set with `clear_at: "next_user_message"`. Those messages can't carry `cache_control`, and once a later user message clears them they are never part of a cache key.